Priya coordinates volunteers for a community choir. Most evenings she answers the same questions about rehearsal times from her Zoho Mail account, and she asks whether an AI assistant could send those replies for her, beyond just looking through her inbox.

The Zoho Mail MCP connector, which lets AI assistants work with email and mailbox data in natural language, can do this under one condition. Its listing in the Claude marketplace states: "With the required permissions, it can also send and manage emails on behalf of users."

Sending is therefore tied to permissions. For Priya, the connector can send rehearsal replies on her behalf only if the required permissions are in place. The listing does not name those permissions or say how they are granted.